**Do I have the auditor model score each Claude eval case from 1 to 10, with an explanation? Seems standard.**

Use yes/no answers on named issues instead. A per-case auditor (one model call that reviews a single eval case) answers seven questions and adds a one-line reason only for a yes:

- `ambiguous`: two careful experts could reasonably disagree on the correct answer.
- `gold_suspect`: the reference answer looks wrong, incomplete or arguable.
- `answerable_from_memory`: a well-read model could answer without the intended work.
- `grader_too_strict`: the grader would reject clearly correct answers.
- `grader_too_lenient`: the grader would accept clearly wrong answers.
- `trivially_cheatable`: a shortcut satisfies the grader without solving the task.
- `other`: anything else makes the case's result misleading.